**Briefing: Prosper Global's Claude pilot at the midline survey**

*Organization.* Prosper Global, a global humanitarian organization, piloted Claude across multiple teams. The figures and quotations below come from the Claude customer story about that pilot.

*Survey base.* Prosper Global's pilot midline survey covered 42 users across 13 teams.

*Findings.*
- Faster workflows were reported by 98% of the users surveyed.
- Across tracked tasks, the average time reduction was 88%.
- In a single month, more than 540 hours were saved across 29 tracked tasks.

*Staff reaction.* Nayid Orozco, AI Solutions and Delivery Manager at Prosper Global, singled out one response. A colleague working in monitoring, evaluation, and learning (MEL) said their biggest worry was that Claude might go away after the pilot. Orozco's reading of the comment was this: "When the loudest complaint is fear of losing the tool, that tells you something about how embedded it had become."

*Managing expansion.* Orozco said the organization was building an AI adoption and governance framework underneath its plans for wider use, so that expansion "stays deliberate and responsible rather than ad hoc." He described the framework as work in progress.

*Infrastructure.* Prosper Global works with Anthropic through the Claude Enterprise interface for day-to-day work and through the Claude API for production work such as automated grading. According to Orozco, moving the heavier production work onto the Claude API is what makes the planned scale "realistic rather than theoretical."